**Q: For the Learning goal row, I figured something like "students understand" plus the standard would do. Does `k12-check-for-understanding` accept that?**

It doesn't. Anthropic's `k12-check-for-understanding` skill rules out writing the teacher guide's Learning goal as "students understand [standard]".

The skill instead tells Claude to write two sentences, one thought each, under about 30 words. The first says what a student who has this can do. It takes the form "Students can …" and is scoped to the confirmed focus, meaning the particular part of the mathematics settled on for this check. The second sentence says how that ability shows up in the items of this check.